# Comparing the four `/claude-api` commands used by single-agent-loop

The `single-agent-loop` skill, part of Anthropic's `single-agent-loop-kit` repository, helps fold subagents into one main agent loop one measured change at a time. Four of the commands it relies on share the `/claude-api` prefix. The table gives each one's job as the skill describes it.

| Command | What it works on | What it does |
| --- | --- | --- |
| `/claude-api build-eval` | An eval set | Builds one or adapts one |
| `/claude-api hillclimb` | A prompt, skill or tool description | Tunes it against an eval |
| `/claude-api prompt-audit` | Instructions | Finds those written for older models |
| `/claude-api cost-optimize` | Spend | Profiles it once the design has settled |

An eval here is the set of tasks on which the system is scored before and after each change. Both `build-eval` and `hillclimb` involve one, but from opposite ends: `build-eval` creates or reworks the eval set, whereas `hillclimb` treats an eval as the target and changes the prompt, skill or tool description being scored.

Although `hillclimb` and `prompt-audit` both concern wording, they answer different questions. The former is a tuning command driven by an eval. The latter is a search, and what it looks for is instructions that were written for older models.

Only `cost-optimize` comes with a timing condition in the skill's description. It profiles spend after the design has settled, which sets it apart from the skill's own `scripts/estimate.py`. That script estimates the tokens the next eval run will use from a run that was already measured, and the skill requires such an estimate before a paid run.